**Hit the budget cap on a Claude Managed Agents session. Can I send one more instruction to get a quick summary out of it?**

Not while it is paused there. A Claude Managed Agents session stopped with `budget_reached` refuses events that would start new work, and a fresh instruction asking for a summary is new work. The session accepts only settle events, which are events that resolve work already under way. There are four of them:

- `user.tool_confirmation`
- `user.tool_result`
- `user.custom_tool_result`
- `user.interrupt`

You can still deliver a pending tool result, answer a confirmation or interrupt, but a `user.message` is not on the list. The session's status during this pause is `idle`, so look at the `stop_reason` to recognize the budget case.